An allowlist of model names in a comic book shop's deployment script has the Opus and Sonnet entries filled in, and its maintainer wants the rest before she configures a pull-list assistant in the browser. The Claude Console's builder for Claude Managed Agents supports twenty models, and twelve minus three, nine of them, come from the remaining families. The Fable models are `claude-fable-5-2`, `claude-fable-5-1` and `claude-fable-5`. The Mythos models are `claude-mythos-5-2`, `claude-mythos-5-1`, `claude-mythos-5` and `claude-mythos-preview`. The Haiku models are `claude-haiku-5-5` and `claude-haiku-4-5-20251001`. She picks the model in the same field where she writes the system prompt. The builder is in beta on every one of these models, and Managed Agents requires the `managed-agents-2026-04-01` beta header on the Claude API and Claude Platform on AWS.